# How to set Cowork task retention before giving members Claude Code

These steps are for administrators in a Claude Enterprise organization with the HIPAA configuration applied, whether the unified configuration or the earlier one for Claude Code (local mode) and Cowork (local mode). Cowork (local mode) is Cowork running in Claude Desktop on a member's macOS or Windows computer, where each task has a folder with its transcript, uploaded files, and outputs.

**1. Choose the number of days.** Find how long your records policy lets a computer keep Cowork tasks. The setting `cleanupPeriodDays` accepts only a whole number of 1 or more.

**2. Put the value in Claude Code's managed settings.** For 45 days, `managed-settings.json` contains:

```json
{
  "cleanupPeriodDays": 45
}
```

If you skip this step, Claude Desktop falls back to whatever the member has in `~/.claude/settings.json`, or to 30 days.

**3. Repeat it in server-managed settings, if your organization uses them.** Ask an Owner to set `cleanupPeriodDays` there as well. Claude Desktop reads server-managed settings for its deletion check, and it uses one managed source at a time.

**4. Have members copy out their work.** Before you give members access to Claude Code, ask them to copy anything they need out of their task folders, which are in `local-agent-mode-sessions` in the Claude Desktop data folder. Moving someone from a **Chat** seat to a **Chat + Claude Code** seat counts as giving access.

**5. Grant access.** From then on, members' computers can permanently delete Cowork (local mode) tasks that have been inactive for longer than `cleanupPeriodDays`, which is 30 days by default.